# Acceptance test plan for a single sign-on configuration

This plan checks sign-in on a self-hosted Claude Managed Agents server. The configuration sits in the settings file, because `auth.issuers` and `auth.refuse_server_api_key` are file-only.

```yaml
auth:
  refuse_server_api_key: true
  issuers:
    - name: corp
      issuer_url: https://id.example.com
      audiences: [cma-server]
      roles:
        - group: platform-owners
          role: admin
        - group: "squad-*"
          role: developer
```

## Cases

| Input | Expected result |
| --- | --- |
| Token with `iss` equal to `https://id.example.com`, `aud` of `cma-server`, group `squad-search` | The role is `developer`, since `*` matches any run of characters. |
| Same token with `platform-owners` added | Two pairs match and the highest role, `admin`, applies. |
| Token whose only group is `finance` | No pair matches and `default_role` is unset, so the entry assigns no role. |
| Token whose `aud` is another application's client ID | The value is not in `audiences`, so the token is not accepted. |
| Request with the server API key | The key is refused on every route. |
| Admin CLI command that takes the key | The command fails. |

## Review before sign-off

- Compare `issuer_url` with the `iss` claim of a real token. It must be exactly the same. Both `issuer_url` and `audiences` are required.
- If someone proposes adding an application's client ID to `audiences`, confirm that its tokens go nowhere else. The server accepts them from anyone who holds one.
- The entry needs `roles`, `default_role`, or both. Add `default_role` (`admin`, `developer`, or `user`) only if everyone able to get a token for this audience should have access.
- For patterns that vary by a single character, use `?`.
- Keep at least one issuer while `auth.refuse_server_api_key` is `true`. Its default is `false`.